**Why a Managed Agents cost of "131" is not 131 dollars**

A cost of `"131"` returned by the Claude Managed Agents beta means one dollar and thirty-one cents. Money comes back as a whole number of USD minor units inside a string, so printing it unconverted overstates the spend a hundredfold. Dividing by 100 and formatting to two decimal places gives the dollar figure. In this Python snippet, `money` is the object being converted:

```python
from decimal import Decimal

money = usage.list_cost
print(f"${Decimal(money.amount) / 100:.2f}")
```

The `usage` variable is the usage of a retrieved thread or session, and the value following this convention is the amount in `usage.list_cost`.